**Q: SSH allowlist defined in several places. Which one does Claude Desktop use?**

Claude Desktop looks for `sshHostAllowlist` in this order:

1. A Claude Desktop configuration that an administrator delivers. That means machine-scoped device management (`HKLM` policy on Windows, a configuration profile on macOS, `/etc/claude-desktop` on Linux), the Enterprise Admin Console, or a trusted bootstrap server, whose `bootstrapUrl` is set through device management or covered by `trustBootstrapDelivery`.
2. Claude Code's managed settings on the device.
3. A Claude Desktop configuration that the user applied locally in the in-app configuration window. User-scope registry policy (`HKCU`) counts as applied locally.

If the app finds no list in any of these, SSH remote sessions are off.